Every new hire needs the same kind of first-week plan with different details, so an HR team using Claude does not have to rewrite its request each time. After one plan turns out right, the person stays in that conversation and asks Claude to convert the request into a skill, a stored set of instructions for a single task. Claude Academy's HR tutorial begins that message with "Turn this request into a skill called first-week-plan" and then spells out the inputs, sources and output. Where skills are off for the person, reusing the first message is the alternative.